To stop clicking through setup screens, a developer at a weather-data company wants a pipeline that manages the organization's keyless access to Claude by itself. He plans to point its administrative grant at `inference-worker`, the machine identity that already serves forecasts with the `developer` role.

That pairing is not valid in Claude Platform's Workload Identity Federation (WIF). A federation rule binds an identity provider to a target service account, the non-human identity that minted tokens act as. A rule with `oauth_scope: org:admin` must target a service account whose `organization_role` is `admin`. The pipeline therefore needs a service account with that role. The role is set with an interactive token from a person's own login or in the Claude Console, since a federated token cannot set it. The `org:admin` rule itself is created in the Console, because OAuth callers of the Admin API cannot create rules with that scope.